**Seeing a delivery schedule instead of reading about it**

Marisol manages a regional bakery and keeps asking Claude to explain how her overnight baking, packing and van routes overlap. Three paragraphs later she still sketches boxes on a napkin to follow the answer.

The feature that fits is custom visuals. Claude can generate diagrams, charts and interactive visuals directly in the conversation. When a visual would explain something better than text, Claude builds one from scratch, shaped to the specific question, and renders it inline as part of its response. The diagram Marisol gets is made for her schedule and appears inside the reply she is already reading.

She can describe the shifts and routes and write, "Draw this as a diagram." Custom visuals are in beta and available to all Claude users on web and desktop, in both chat and Cowork.